The launch command for Claude's Python orchestration mode example, a script whose lead agent can dispatch parallel subagents, looks like this:

```bash
python orchestration_mode.py "Review this repository for flaky tests and propose fixes."
```

Where you run it matters: start it in the directory that the agents are meant to work in, such as the root of the repository under review. Those agents execute bash commands without a sandbox, so both that location and the surrounding environment have to be ones you are comfortable exposing.